**Briefing: passing GL Reconciler results to Month-End Closer**

*What produces the breaks.* GL Reconciler is a managed-agent template in the anthropics/financial-services repository. For a given trade date and set of asset classes it finds breaks, the discrepancies between general ledger and subledger, traces their root cause, and prepares an exception report for a controller to sign off.

*What makes them verified.* A worker called the `critic` checks every break a second time, independently and against trusted sources. This happens before the orchestrator, the coordinating tier, hands the set to the `resolver`, which writes the report.

*How they reach the next agent.* To feed verified breaks into Month-End Closer, the orchestrator includes a `handoff_request` for `month-end-closer` in its final output. A router outside the agent then picks up that request and delivers it as a new steering event, the kind of message that directs a managed-agent session.

*Who does the routing.* Two options exist. The repository's `scripts/orchestrate.py` can route the request, or a team can use its own Temporal or Airflow worker for the job.

*Where to find the pattern.* The handoff uses an allowlist together with payload validation, and `scripts/orchestrate.py` is the place to see how that pattern is written.